Elixir runs the backend of a beekeeping journal app, so its developer sends plain HTTP requests and wants Claude billed through the company's Google Cloud project. She needs to know where to send them.

Claude Models on Google Cloud (Anthropic managed) fits: it is the Claude API, run by Anthropic, with Google Cloud handling access and billing. Requests go to `claude.googleapis.com`, not `https://api.anthropic.com`. The base URL carries her project ID, the location `global`, and her workspace ID, which starts with `wrkspc_`:

```text
https://claude.googleapis.com/v1/projects/{project}/locations/global/workspaces/{workspace}/invoke
```

She then adds the ordinary Claude API path after `invoke`. For the Messages API, that gives:

```text
https://claude.googleapis.com/v1/projects/my-project-id/locations/global/workspaces/wrkspc_01AbCdEf23GhIj/invoke/v1/messages
```

Each call authenticates with a Google access token in an `Authorization: Bearer` header.